Senior engineers at a web-hosting provider spend their mornings on tickets that frontline agents pushed upward, while customers grumble about needing several exchanges to get a fix. Now that Claude routes the queue, the developer wants to see whether both problems ease.

First-contact resolution rate measures the percentage of tickets resolved during the first interaction with the customer. Higher rates indicate efficient routing and well-prepared support teams. Industry benchmarks typically run from 70 to 75 percent, and top performers reach 80 percent or higher.

Escalation rate measures how often tickets must go up to higher tiers of support. Lower rates often indicate more accurate initial routing. The target is below 20 percent, and best-in-class systems achieve 10 percent or less.

Both criteria are useful for ticket routing whether Claude or a system without a large language model assigns the tickets.